# Events in the Model Context Protocol

The Model Context Protocol (MCP) is request-driven: a user or a model asks for something, and a server answers. That pattern leaves out work that starts when nobody is asking. A new email arrives, someone pushes to a repository, or a production incident begins, and an agent should respond. Without a dedicated mechanism, a client finds out about server-side changes only by polling or by holding a connection open. A server also has no standard way to state what can be watched, which parameters a watcher may supply, and what will be delivered.

SEP-3415, an Extensions Track proposal created on 2026-10-05 and now in Final status, defines an extension called Events to fill this gap. With Events, an MCP client subscribes to things that happen in an upstream system, for example a Slack message, a GitHub push or a PagerDuty incident. An agent can then react when they occur, without the user being present.

## Event types

A server describes what it offers through `events/list`. Each event type in the list has four parts:

- a name
- an `inputSchema`, which describes the subscription arguments
- a `payloadSchema`, which describes the payload
- the delivery modes that the type supports

## Subscriptions and occurrences

To subscribe, a client supplies the pair `(name, arguments)`, naming an event type and giving the subscription arguments. It then receives event occurrences, each of the form `{eventId, name, timestamp, data, cursor}`. The `cursor` is an opaque value defined by the server, which lets the client resume after a disconnect, although replay is optional for each event type.

The canonical list of subscriptions belongs to the client, so the client is the party that holds the definitive record of what it is watching.